A brand protection manager has found a knockoff and wonders whether Claude will move on to a warning letter after assessing it. In the ip-legal plugin of Anthropic's claude-for-legal repository, the infringement-triage skill has Claude offer a cease-and-desist draft only when two things hold: the triage points toward an assertion, and the posture in the practice profile (the record of the team's enforcement posture, portfolio and approval matrix) supports it. The offer reads:

> Want me to draft a cease-and-desist on this? Run `/ip-legal:cease-desist`. I'll use the flag list from this triage as the factual basis and apply the approval chain from your practice profile — the letter won't go anywhere without the approver signing off.

The flag list is the triage's set of factors, each marked with the side it favors. The manager gets an offer, and sending still waits on the approver.